**Can I give a Claude Managed Agent a standing persona, or must I repeat "act as a reviewer" in every message? I'm using TypeScript.**

Set it once on the agent. `client.beta.agents.create` in the TypeScript SDK accepts a `system` string, the system prompt, next to `name`, `model` and `tools`:

```typescript
const agent = await client.beta.agents.create({
  name: "Code Reviewer",
  model: "claude-opus-5-6",
  system: "You are a senior code reviewer.",
  tools: [
    {
      type: "agent_toolset_20260401",
      default_config: { enabled: true, permission_policy: { type: "auto" } },
      configs: [
        { name: "web_fetch", enabled: false },
        { name: "web_search", enabled: false },
      ],
    },
  ],
});
```

Agents are persistent, so make this call during setup, store `agent.id`, and pass it to every later `sessions.create`. It doesn't belong in the request path. If one session needs different instructions, the `agent_with_overrides` form of `agent` overrides `system` for that session only.